**`dotnet add package Anthropic` and OpenTelemetry**

`dotnet add package Anthropic` is the command for installing or upgrading the Anthropic C# SDK at the start of OpenTelemetry tracing setup, where the latest version is wanted.

```bash
dotnet add package Anthropic
```

When the application doesn't use the OpenTelemetry SDK yet, one further command installs it with a console exporter, the component that later prints spans:

```bash
dotnet add package OpenTelemetry.Exporter.Console
```